`/cancel-ralph` is one of the two commands listed in the README of Anthropic's Ralph Loop plugin for Claude Code. It cancels the active Ralph loop, which is the cycle started by `/ralph-loop` in which the same prompt is fed back to Claude whenever it tries to exit. The documented usage is the command alone:

```bash
/cancel-ralph
```